**Q: Someone in my department mentioned a Claude course for scientists. How big a time commitment is it, and do I get a certificate at the end?**

That is AI Fluency for Scientists, a Claude Academy course currently in beta. It is a structured program that teaches you how to approach your scientific work in an AI-fluent way.

Plan on about 3 hours in total, spread over 40 lessons. Each lesson takes 2 to 7 minutes, so you can fit one or two between other tasks. Most lessons are hands-on exercises that you carry out in Claude.

The course offers no completion badge, so don't expect one for finishing all 40 lessons.